# How Claude Desktop on 3P reaches the network through a corporate proxy

In most environments, Claude Desktop on 3P runs behind a corporate HTTP proxy with no extra configuration. Three situations call for setup work. A proxy other than the one in the OS settings has to be pinned from managed configuration, a proxy that inspects TLS traffic needs devices to trust its certificate, and a proxy that asks for a username and password needs a local forwarding proxy in front of it.

Most of the product's connections come from three parts, and they do not all resolve the proxy the same way.

**The app** is the Claude Desktop window. It handles sign-in, the connection test, Web Fetch in the Claude tab, remote managed MCP servers, and the sync of plugin marketplaces you have configured.

**The agent** is the Claude Code engine, which the app runs for every session in the Claude and Code tabs. It sends inference requests and opens its own remote MCP connections, for example to a server bundled by a marketplace plugin or a user-added plugin. In Code sessions it also performs its own web fetches and plugin installs.

**The sandboxed shell** is the isolated environment that executes the commands the agent runs in a task, such as `curl`, `pip` and `npm`. When Unified Claude is on, a task started from the home screen runs its commands there.

The app has the simplest default. With no proxy-related configuration, it follows the operating system's proxy settings, including a PAC (proxy auto-configuration) script or automatic proxy detection if the OS uses one. Because PAC rules are evaluated for each request, the app can send one host through one proxy, a second host through another, and a third directly, just as the script specifies.